An investigator at a payments company suspects that money leaves one account, hops through several others and comes back. She has been tracing the hops by hand in a spreadsheet, because ranking transactions by similarity does not show who pays whom.

Graph traversal answers that question. The Claude Cookbook's MongoDB Atlas fraud-review example for Claude Managed Agents uses MongoDB's `$graphLookup` stage, through its Python helper `build_graph_pipeline`, to follow `sender.account_number` -> `recipient.account_number` links and surface a network such as a circular money-flow ring. `summarize_ring` then reduces the chain to signals including `network_size`, `circular_flow` and `suspicious_patterns`. The result is a relationship signal, deliberately kept separate from the similarity ranking.

```python
graph_doc = next(
    iter(coll.aggregate(build_graph_pipeline("ACC-RING-A", collection=coll.name))), {"chain": []}
)
ring = summarize_ring(graph_doc, seed_account="ACC-RING-A")
```

On the seed data this reported `network_size=4 circular_flow=True suspicious=True`.